Browser use is the Anthropic-provided tool on Claude Platform for work inside webpages, such as filling forms, reading page content and working across tabs. The developer's application drives a browser that it controls and returns screenshots or page state. Claude combines clicks and typing with calls to page-aware member tools, for example `find` or `read_page`. As a result, Claude can act on element references in addition to pixel coordinates.